**Q: Some lots come through with no cost basis. My understanding is that the portfolio-rebalance-review skill leaves the tax figure unestimated in that case. Correct?**

Correct. In the draft rebalance plan that the portfolio-rebalance-review skill in Claude for Financial Advisors produces, each row has an `Est. Tax Impact` cell. When there is no cost basis for the lot, the skill tells Claude to write "— cost basis not available" in that cell and never to put an estimate there. The gap also carries through to the plan's totals. Any total that would need the missing figure has to say which rows it leaves out, so an advisor reading it can tell that the number covers only part of the plan.